**Planning a longer range or an extra dimension in a tag report**

An eligible Claude Enterprise organization that wants more than one month of tagged cost, or wants to add `claude_project_id` as a further breakdown, has two things to look up for this beta Usage and Cost Analytics API report. Everything to consider for a report by project tag carries over to reports with chat and session tags. In addition, any change of range or added dimension should be compared against the limits on grouping by `tags.claude_apps`.